`~~erp` is the placeholder that the finance plugin in Anthropic's knowledge-work-plugins GitHub repository uses for the ERP / accounting category, meaning whatever tool of that kind the user connects. The plugin includes no server for it. In CONNECTORS.md, the included-servers entry is a dash followed by the note "no supported MCP servers yet". Four products are listed as other options for the category: NetSuite, SAP, QuickBooks and Xero.